**The "audience_" reason codes in `error_subtype`**

Four `error_subtype` values on the Claude Compliance API activity `mcp_server_managed_auth_token_exchanged` (`GET /v1/compliance/activities`) explain identity assertions refused under Claude-issued auth, where Claude issues the assertion for MCP auto-connect:

- "audience_not_pinned": no authorization server is confirmed for the MCP server, for example because its URL was changed.
- "audience_changed": the authorization server's issuer identifier is no longer the confirmed one.
- "audience_invalid": Claude does not issue assertions for that issuer identifier, for example because it is not a plain https URL on a public host name.
- "audience_anthropic_host": that issuer identifier is on a host Anthropic controls.